**Q: Where in the road trip planner's interface can I watch the reviewer and the planner talk?**

In two places, both fed by the same Claude Managed Agents session events. The chat shows two chips: "to Plan reviewer" for the draft going out and "from Plan reviewer" for the critique coming back. The rail gives more detail: `session.thread_created`, then both `agent.thread_message_*` events with their full text, then the thread's status events as it goes idle.

Look at the end of the answer too. According to the README of this anthropics/claude-quickstarts demo, the final reply of the planner, configured on `claude-sonnet-5`, ends with a "Reviewer flagged" line when the critique raised something it could not verify from the APIs.